**From pass rates to a verdict on effort**

Matching results at a cheaper and a costlier Claude API effort setting show that the cheaper one is doing the workload's job; such a curve is called flat. A clear gain at the costlier setting demonstrates that it pays for itself, which is a steep curve. When particular tasks flip from one outcome to the other as effort changes, the curve is mixed. These three shapes are how an effort sweep is summarized.